Two columns in a report on a meeting-minutes generator confuse the team lead: the text streams briskly, yet the minutes are done late. The columns cover different spans of a Claude API response. Output speed, or OTPS (output in tokens per second), describes how fast the response arrives between the first token and the last. The delay before the first token is outside it, and thinking tokens are inside it. Time to finish, which some call TTLT, is the wait until the response is complete.

Suppose a response starts 2 seconds after the request and delivers 1,200 tokens, thinking included, over the next 20 seconds. Its output speed is 60 tokens per second and its time to finish is 22 seconds. Staff who can only circulate completed minutes feel the 22 seconds, so the lead tracks time to finish as the wait to shorten.